**Monthly API credits on Claude Max and Team plans**

Claude Max and Claude Team plans come with monthly credits for the Claude API. To claim them, the plan holder links a Claude Console organization to the plan. The Claude Console is the side of Anthropic's offering used to access the API, and a Console account operates independently of the Claude account that carries the Max or Team plan, even if both share an email address.